A contractor finishing a payments integration tries to start a review of his branch in Claude Code, and it never begins. He pastes a fragment into the team chat, `Ultrareview could not launch`, and asks what it means.

That fragment alone doesn't identify the cause. Claude Code prints the reason after the colon that follows those words, so a colleague asks him for the entire line. The text after the colon decides the next step. If it concerns his sign-in, his plan, or his provider, the thing to check is the Ultrareview requirements, compared against his own setup. He should also keep this error apart from `Ultrareview did not start`, which is a separate Claude Code message grouped with the command-line errors.